**Q: New to Zoom Contact Center here. What areas does its API actually cover?**

A: The Zoom plugin for Claude keeps an endpoint inventory that divides the Zoom Contact Center API into 25 tags, or named groups of related operations. They are Address Books, Agent Statuses, Asset Library, Call Control, Campaigns, Dispositions, Engagements, Flows, Inboxes, Logs, Messaging, Notes, Operating Hours, Queues, Recordings, Regions, Reports V2 (CX Analytics), Reports (Legacy Reports), Roles, Routing Profiles, Skills, SMS, Teams, Users and Variables. Together these tags hold 278 endpoint operations. The inventory lives in `contact-center.md` in the plugin's `rest-api` skill and mirrors Zoom's official API Hub OpenAPI document for Contact Center.